**I've built a few iOS apps, and for my next one I want my own meeting screens and users who can host. I assumed the Zoom plugin's iOS skill only deals with joining a meeting in Zoom's stock interface. Is that the case?**

No, its scope is wider than that. The `zoom-meeting-sdk-ios` skill, part of the partner-built Zoom plugin for Claude in the anthropics/knowledge-work-plugins repository, covers embedding Zoom meetings in iOS with either the default UI or a custom UI. Hosting is in scope as well: the skill handles starting a meeting as host with a ZAK.

Two more topics appear in its description, namely PKCE plus SDK authentication and mobile lifecycle handling. The description puts it this way: "Use when embedding Zoom meetings in iOS with default/custom UI, PKCE + SDK auth, host start with ZAK, and mobile lifecycle handling."